Turquoise is a plugin listed in the Claude Marketplace on claude.com. It connects Claude to the healthcare pricing data of Turquoise Health, which the listing describes as proprietary. The listing's one-line summary reads "Query Turquoise's proprietary healthcare pricing data." Once Turquoise is connected to Claude, a user can query and explore that pricing data through Claude.